**403 on a Safety Cases API message read: AWS and Google Cloud**

A 403 error on a message read, which is a Safety Cases API request to read a flagged message, has a platform-specific fix. On Claude Platform on AWS or Claude Models on Google Cloud (Anthropic managed), check your setup against each step for getting access to the Safety Cases API. Go through all of those steps.